Screen sharing that begins or ends in a Zoom Video SDK for Web session is reported with two different payload shapes, each identifying the user by `userId`. When someone starts or stops sharing, a `state` field reads `'Active'` or `'Inactive'` in `active-share-change`. When a peer's share state changes, an `action` field reads `'Start'` or `'Stop'` in `peer-share-state-change`.

```typescript
client.on('active-share-change', (payload: {
  state: 'Active' | 'Inactive';
  userId: number;
}) => {});

client.on('peer-share-state-change', (payload: {
  action: 'Start' | 'Stop';
  userId: number;
}) => {});
```